**Passing a CSV to an agent on self-hosted Claude Managed Agents: what has to be true?**
*We're on Kubernetes for one environment, and I launch workers by hand for another.*

First, set up the Files API on your server, since uploads fail until you do. In the Kubernetes environment there's a second step: sandboxes receive files only after you also turn on copying. The hand-launched environment won't get the CSV this way, because workers that you start yourself don't get files, even with the Files API set up. One more limit persists after setup on a self-hosted Claude Managed Agents server: clients can't download the files they uploaded.